Tomorrow's task list for a developer at a laundromat-network startup includes "find the right header string for agent calls and store it in config." She assumes that a beta feature means adding a header to every request by hand.

The C# SDK makes that task unnecessary for Managed Agents. The feature's methods are reached through `client.Beta`, for example `client.Beta.Environments.Create`, `client.Beta.Agents.Create` and `client.Beta.Sessions.Create`, and they add their beta header themselves. A call is written with its parameters only:

```csharp
using Anthropic.Models.Beta.Sessions;

var session = await client.Beta.Sessions.Create(new()
{
    Agent = agent.ID,
    EnvironmentID = environment.ID,
});
```

Here `client` is the SDK client, and `agent` and `environment` are objects created during setup. No header value appears in the code or in her configuration file.